**The `messages` and previous message ID accessors by language**

Two accessors report the state of the Claude SDK helper for message threads (beta header `message-threads-2026-08-12`). The first gives the full conversation. The second gives the response `id` that the next turn continues from.

| SDK | Full conversation | Response `id` to continue from |
| --- | --- | --- |
| Python, Ruby | `thread.messages` | `thread.previous_message_id` |
| TypeScript | `thread.messages` | `thread.previousMessageId` |
| C# | `thread.Messages` | `thread.PreviousMessageID` |
| Go | `thread.Messages()` | `thread.PreviousMessageID()` |
| Java | `thread.messages()` | `thread.previousMessageId()` |
| PHP | `$thread->messages()` | `$thread->previousMessageId()` |